**Q: My guess is that the Unreal Engine Skills plugin for Claude Code is a thin wrapper with a dozen or so commands for actors and blueprints. Fair?**

That underestimates it. According to its claude.com marketplace listing, Unreal Engine Skills exposes hundreds of tools, grouped into 30+ toolsets and made available via Unreal's ToolsetRegistry. Actors and blueprints are two of the areas covered, but the list continues with materials, Niagara, Control Rigs, Sequencer, State Trees, widgets, the Gameplay Ability System and automation testing. The listing ends that list with "and more," so those named areas are not the complete set. Claude Code reaches these tools in Unreal Editor through the Model Context Protocol (MCP).